**Bedrock InvokeModel, model referenced by an ARN-versioned ID, system message inserted at turn six. Rejected. Would moving to Converse fix it?**

It would make things worse: Amazon Bedrock's Converse API accepts no mid-conversation system messages for Claude at all. InvokeModel does take them, but on a shorter list of models than Anthropic's general one. ARN-versioned models are excluded, which explains your rejection, and so are the older Claude Mythos models. The fix is to stay on InvokeModel and call a supported model that is not ARN-versioned.

One related limit to plan for: mid-conversation tool changes, a separate beta feature, do not work through the InvokeModel API according to the docs. Getting system messages accepted there won't let you change tools partway through as well.